A first-year graduate student has a raw single-cell RNA dataset, a notebook open, and three questions: how to clean the data, which model suits it, and how to train that model from Python. Three functions in `scripts/model_utils.py` match those questions. The file belongs to the scvi-tools skill in Anthropic's bio-research plugin and holds importable functions for custom workflows.

`prepare_adata()` handles data preparation, which means quality control (QC), selection of highly variable genes (HVGs) and layer setup. `auto_select_model()` suggests the best model, which helps when the choice is unclear. `train_scvi()` does the training, and despite its name it trains either of two models. One is scVI, which the skill lists for unsupervised integration of scRNA-seq data. The other is scANVI, which the skill lists for labeled data, label transfer and semi-supervised integration.